**Escalation owners in `oncall-setup`**

Escalation owners is the third block of Phase 2 (Interview) in the `oncall-setup` skill of Anthropic's oncall-kit. Claude works with the human to resolve every routing-tree conflict flagged in Phase 1 and collects the real group handles, routing to groups rather than individuals. If Phase 1 produced a bus-factor finding (one person handled most incidents across classes), Claude raises it as a resilience question and the team decides whether load should be distributed differently.